**Q: What does `script_failed` cover in Claude Desktop's EDR install events, and can I get the exit code?**

`script_failed` is the `edr_outcome_kind` used when the EDR (endpoint detection and response) package's `install.sh` ran and failed, or when Claude's virtual machine couldn't start the script or lost track of it. So it doesn't always mean the script ran to the end. Common `edr_outcome_reason` values are `script_exit_nonzero`, `script_timeout`, `script_signaled`, `script_not_started` and `script_outcome_unknown`. The `exit_code` attribute on the `lam_vm_edr_extension_install_failed` event gives the script's exit code for two of them, `script_exit_nonzero` and `script_not_started`.